# How to run a first session in a Claude Managed Agents cloud sandbox (Python)

These steps assume an existing Python SDK `client` and an `agent` that you have already created.

**1. Know the header.** Cloud environments need the beta header `managed-agents-2026-04-01`. Beta headers are how Claude Platform grants access to experimental features and new model capabilities that are not yet part of the standard API.

**2. Pick any supported model.** Your choice of model, for example `claude-opus-4-8` or `claude-haiku-5-5`, has no bearing on release stage: cloud sandboxes are in beta on all the models that support them.

**3. Create the environment.** An environment defines the sandbox where the agent runs. You create it once and reuse its ID.

```python
environment = client.beta.environments.create(
    name="python-dev",
    config={
        "type": "cloud",
        "networking": {"type": "limited", "allow_package_managers": True},
    },
)
```

With `limited` networking and package managers allowed, the sandbox can reach package registries and code hosts. Other hosts must be added to `allowed_hosts`.

**4. Start a session.** Pass the environment ID as a string.

```python
session = client.beta.sessions.create(
    agent=agent.id,
    environment_id=environment.id,
)
```

Every session gets its own isolated Linux container, even when several sessions share one environment, and sessions do not share filesystem state.

**5. Plan for what remains.** Sessions are stateful resources, and a session's transcript persists until you delete it. Keep track of the sessions that you start so that you know which transcripts exist. Managed Agents with cloud sandboxes is not eligible for zero data retention (ZDR); only self-hosted Managed Agents under Legacy ZDR is excepted.